Oluwaseun is an engineering director overseeing several squads. Every week teammates ask him what moved forward, what is stuck, and what they should look at first, and he spends an afternoon assembling the answer by hand.

His organization could lean on Linear for this. Linear is a product development system listed in the Claude Marketplace as "Powered by Claude," and its listing includes the item "Keep everyone informed." According to that listing, Linear can summarize progress, surface blockers, and draft project updates so that teammates can see what needs attention. Those three actions line up with Oluwaseun's three recurring questions: the summary covers what moved, the surfaced blockers show what is stuck, and the drafted update gives him something to share so people know where to look.